`anthropic_beta_workspace`, a resource of the public beta Anthropic Terraform provider, has one required argument: `name`, the name of the workspace. Everything else is optional: `betas`, `data_residency`, `deletion_protection`, `display_color`, `external_key_id`, `inference_data_privacy`, `tags` and `user_profile_id`. `display_color` is the hex color code that represents the workspace in the Anthropic Console, and `tags` holds string key-value pairs whose keys may not begin with `anthropic`.

```terraform
resource "anthropic_beta_workspace" "example_beta_workspace" {
  name          = "Workspace Name"
  display_color = "#6C5BB9"
  tags = {
    env  = "prod"
    team = "platform"
  }
}
```